**Q: New to the Python Agent SDK. When a run fails, do I really have to parse "exit code 1" messages to work out why?**

Not since version 0.2.140. In that release the Claude Agent SDK for Python started raising `ResultError`, in place of a bare "exit code 1" error, when the CLI exits after a terminal error result. `ResultError` is an exported subclass of `ProcessError`, and it carries `subtype`, `errors`, `result`, `api_error_status`, `terminal_reason`, `session_id` and the raw `data` dict.

```python
try:
    ...  # run the agent
except ResultError as e:
    print(e.subtype, e.api_error_status, e.terminal_reason)
```

Those fields let you branch on the failure reason without string matching.